# How to allow more domains for a Claude Code scheduled task

Cloud scheduled tasks in Claude Code (research preview) get their network access from a cloud environment. The **Default** environment uses **Limited** access with **Allow package managers** checked, so runs reach the default allowlist. Requests to a blocked host fail with an error such as a `403` or `ENOTFOUND`.

## Check two exceptions first

- If your organization has the unified HIPAA configuration applied, neither the default allowlist nor these steps apply. Use the separate procedure for network access with the unified HIPAA configuration. A run that starts a new session uses the change made there.
- An organization-shared environment opens read-only in this dialog. An Owner changes it from the **Cloud environments** page in admin settings.

## Steps for one of your own environments

1. Go to claude.ai/code/routines and click the task. Open the menu next to its name and select **Edit** to open the **Edit scheduled task** dialog.
2. Find **Cloud environment** below **Trigger**. If it isn't there, look under **Advanced settings > General**. Click the cloud icon showing the environment's name, such as **Default**.
3. Hover over the environment in the list and click the settings icon on the right.
4. In **Edit cloud environment**, select **Limited** under **Network access** and enter your domains in **Allowed domains**. Check **Allow package managers** to allow the default allowlist alongside them. For unrestricted access, select **Full** instead.
5. Click **Save changes**, then close the **Edit scheduled task** dialog behind it.

The new policy applies from the next run.